**Finding the control that syncs a plugin marketplace on claude.ai**

To pull the latest plugin version from the default branch by hand, an Owner of a Team or Enterprise organization first finds the list of plugin marketplaces, and its location depends on the settings layout. Where **Policy** appears as its own page in organization settings, the list is at **Marketplaces**. Otherwise the path is **Organization settings > Plugins & skills > Marketplaces**. Each marketplace has a row with a menu, and the item to select there is **Re-sync**, or **Check for updates** when that label appears in its place.